**My Python eval script saves whatever `client.messages.create` returns. How do I turn that list into a parallelism score without crashing on runs that used no tools?**

Filter the Message objects down to those with a `tool_use` block, total the blocks, and guard the division so that an empty list yields 0.0:

```python
messages = []  # Message objects from client.messages.create

tool_call_messages = [
    msg for msg in messages if any(block.type == "tool_use" for block in msg.content)
]
total_tool_calls = sum(
    len([block for block in msg.content if block.type == "tool_use"])
    for msg in tool_call_messages
)
avg_tools_per_message = (
    total_tool_calls / len(tool_call_messages) if tool_call_messages else 0.0
)
print(f"Average tools per message: {avg_tools_per_message}")
```

Here `messages` holds Claude's responses from the Messages API across the run. Text-only responses are excluded from the denominator. A score above 1.0 shows that Claude is making parallel tool calls.